A path like `baseline/out/case_3.html` in an eval attachment has to work for two readers: the claude-api skill's full viewer, which renders the file, and a person who opens it by hand. Writing each `ref` relative to the flow root, the eval's top directory, serves both, so the convention holds under either report builder. The manual case arises when the report offers only links to trace files and renders none of a Claude app's artifacts, which is the behavior of the lite report, `build-report-lite.mjs`.